A coordinator whose own tools look fine can still be refused a new session in Claude Managed Agents (beta), because the agents it relies on are inspected as well. One roster agent, or one entry in `workflows.predefined_agents`, is enough to produce the 400, and so is the session's agent as it stands once overrides are applied. Previously created sessions continue. When tracing this error, look through all of those agents for a custom tool with a name beginning `ant__`.